An agent use case in the Model Context Protocol (MCP) can touch on cross-cutting concerns: authorization, metadata, skills, events, transport, tasks, or external interoperability. Such questions are handled by coordinating with whichever groups are relevant. The body that does this coordinating for the use cases it evaluates is the MCP Agents Interest Group, which also writes up agent-backed use cases, findings, and its own recommendations as documentation.